A comic-script writing tool makes two kinds of Claude calls to the same endpoint: quick one-off title suggestions, and long drafting sessions in which the server remembers the story so far. While labeling calls in his logging dashboard, the developer wants to know which ones fall under the data terms for that server-side memory.

The drafting sessions use message threads, a beta feature of the Messages API. Its data handling terms apply to `/v1/messages` requests that include `thread`, so the dashboard can check the request body for that field:

```json
"thread": {"type": "continue", "previous_message_id": "<previous id>"}
```

For those requests, the terms are: not eligible for zero data retention (ZDR), not eligible for HIPAA, and deletion of the thread's contents no more than 1 hour after its last use. Create requests with `"thread": {"type": "create"}` include `thread` too, so they get the same label.